# Choosing between `/math-proof:solo` and `/math-proof:siege`

Anthropic's math-proof plugin for Claude Code (Apache-2.0, in the `claude-plugins-official` marketplace) offers two skills aimed at hard, research-level mathematics. They share a frame: one problem stated in full goes in, Claude Code's web tools are off for the run, everything written stays in a run folder, and a self-contained `proof.md` comes out. The differences lie in who does the work and how much it consumes.

| | `solo` | `siege` |
|---|---|---|
| Who does the mathematics | Claude, in your session, as one long turn | Rounds of sub-agents |
| Scale | The lighter skill | Dozens of sub-agent runs, well over a hundred if all fourteen rounds run |
| Claude Code version | 2.1.280 or later | 2.1.280 or later |
| Python | Not listed as a requirement | 3.7 or later on the PATH as `python3` or `python`, no extra packages |
| Output folder | `./math-proof-solo/` | `./math-proof-run/` |

**Begin with `solo`.** The plugin's README recommends trying it first. The skill instructs Claude to put its plan and each intermediate result into a notes file before reasoning further, so a response that hits the output limit loses nothing already written down.

**Budget before a `siege`.** On a subscription, the README advises looking at `/usage` ahead of the run. With an API key, the unattended `claude -p` command accepts `--max-budget-usd <amount>`, which halts the run once that amount is spent; issuing the command again resumes it.

One installation provides both skills, through `/plugin install math-proof@claude-plugins-official`. Whichever you pick, work in an empty directory, give each problem its own directory, and run one at a time. The session reports the location of `proof.md` when it finishes.